Priya has been asked to build a prompt that turns messy meeting notes into action lists, using Claude on Google Cloud's Vertex AI. She opens an empty file and doesn't know what to do first.

The prompt engineering cycle in Claude Academy's course Claude with Google Cloud's Vertex AI gives her an order of work in five steps:

1. Set a goal: define what the prompt should accomplish. For Priya, that is an action list from raw notes.
2. Write an initial prompt, a basic first attempt.
3. Evaluate the prompt by testing it against her criteria.
4. Apply prompt engineering techniques, meaning specific methods that improve performance.
5. Re-evaluate to verify that the changes actually improved the results.

She begins by writing down the goal before drafting any prompt text.